**Questions and Answers: Notifications, Collaborators and Sub Account Users in Zoom's Classic Scopes**

These answers follow the classic OAuth scope reference in the Zoom plugin of Anthropic's knowledge-work-plugins repository. A scope is a named permission for a Zoom app, listed with the APIs associated with it.

*Which scope is associated with "Send app notifications"?*
Two are, both in the category Special&ChatBot. One is `app:notification:read`, described as "View chat app notification". The other is `app:notification:write`, described as "View and Manage chat app notification".

*How does an app see who collaborates on a task?*
The API "Get collaborators of a task" is listed under `tasks_collaborator:read` and under `tasks_collaborator:read:admin`.

*Do adding and removing collaborators need different scopes?*
They share scopes. Both `tasks_collaborator:write` and `tasks_collaborator:write:admin` list "Add collaborators to a task" and "Remove collaborator from task".

*Which scope covers a sub account user's assistants?*
The scope `user:master`, which is for viewing and managing a sub account's user information, lists "Add assistants", "List user assistants", "Delete a user assistant" and "Delete user assistants".

*Does `user:master` handle schedulers the same way?*
Its scheduler APIs are for listing and deleting: "List user schedulers", "Delete a scheduler" and "Delete user schedulers".

*Are profile pictures and backgrounds included in `user:master`?*
Yes. The scope covers uploading and deleting a user's profile picture, and uploading and deleting Virtual Background files. It also lists "Get user permissions" and "Get user summary".